Wen's reporting script crashed while computing how long a bulk grading job for a tutoring company had taken. It tried to parse a finish time right after submitting the job and received null.

In the beta Message Batches API on Claude Platform, the finish time is the `ended_at` field of the batch object returned by `POST /v1/messages/batches`. It is an RFC 3339 datetime string that is specified only once processing ends, and it is null until then. Processing ends when every request in the batch has reached one of four outcomes: succeeded, errored, canceled, or expired. Wen's script should therefore treat null as "still unfinished" and calculate the duration from `created_at` only after `ended_at` holds a value. A filled-in `ended_at` does not mean that all essays were graded, because errored, canceled and expired requests also count toward the end of processing; `request_counts` shows the breakdown.